A rollout failure after a settings change to self-hosted Claude Managed Agents on Kubernetes calls for a fix right away. This command reveals it:

```bash
kubectl -n cma-server rollout status deployment -l anthropic.com/role=server --timeout=5m
```

When the new servers can't start, the old servers hold on to the old settings, but only up to their own next restart. The repair therefore shouldn't wait.